**Q: Claude asked to read an entire large file with no limit, so the result must contain the whole thing, correct?**

Not always. When a whole-file read exceeds the token cap, the `Read` tool in the Claude Agent SDK for Python returns only the first page in `content`, and it adds `truncatedByTokenCap` set to True.

That flag sits in the `file` object of a `"text"` output, next to `filePath`, `content`, `startLine` (the line the content begins at), `numLines` (how many lines were returned) and `totalLines` (how many lines the file has overall).

```python
def check_text_read(output: dict) -> None:
    if output["type"] == "text":
        f = output["file"]
        if f.get("truncatedByTokenCap"):
            print(f"First page only: {f['numLines']} of {f['totalLines']} lines")
```